Recommended Actions is one of the headed parts in the one-page template of the executive-briefing skill, which sits in the research agent of Anthropic's claude-agent-sdk-demos repository. Each entry is a numbered item made of three fields: the action, its owner and its timeline. The template shows the pattern like this:

```
1. [Action] - [Owner] - [Timeline]
2. [Action] - [Owner] - [Timeline]
3. [Action] - [Owner] - [Timeline]
```